Marek's last bug report said only that a sync problem was "bad for customers," and it sat untouched. He supports a restaurant ordering system and wants to show how much this one matters.

The customer-escalation skill, from Anthropic's customer-support plugin, advises quantifying business impact where possible along six dimensions:

- **Breadth**: how many customers or users are affected, and whether the number is growing.
- **Depth**: how severely, meaning blocked versus inconvenienced.
- **Duration**: how long it has gone on and how long until it is critical.
- **Revenue**: the ARR (annual recurring revenue) at risk and any pending deals affected.
- **Reputation**: whether it could become public, and whether it is a reference customer.
- **Contractual**: whether SLAs (service-level agreements) are being breached or contractual obligations exist.

The skill's reasoning is that vague escalations get deprioritized, so Marek puts a figure or concrete answer against each dimension he can.